The CFO of a publishing house looks at the Claude line in the budget and asks, "What did this buy us?" The admin, Helene, has totals but nothing describing the work.

Claude Enterprise offers two tools in Analytics for this. Smart reports are reports that Claude writes about how a team uses Claude, drawn from a sample of the team's sessions. They show workstreams and types of output, with spend attached to each at list price. They are off by default, so they have to be turned on first. Surveys are short questions Helene creates in Analytics and members answer inside Claude, capturing what they use Claude for and what it is worth to them in their own words.

If the CFO then asks to rank editors with these reports, Helene declines. Smart reports aren't designed for, and shouldn't be used for, evaluating individual performance or making employment decisions.